**Q: Which of my session IDs is the Compliance API complaining about when it says `Local sessions are not available.`?**

None of them. That 404 does not depend on a session ID. It means that the endpoints for local sessions (sessions that run on users' machines) are unavailable to your parent organization, and this includes the list endpoint, `GET /v1/compliance/apps/sessions/local`.

The condition can be temporary. Nothing on the customer side affects it, so a different key, an added scope, or a changed setting will not clear it. It differs from `Local session not found.`, which is the response for a specific ID that matches no readable session. Both carry the `not_found_error` type.